A script at a garden-supply retailer ends right after the chart upgrade, and its author asks whether fixing the Claude Enterprise MCP tunnel's address really needs anything more.

On Helm, with a server certificate that the setup component issues, it needs a pod restart, because the upgrade doesn't always replace the pods. Three things must be true first: setup has passed, any rollout has ended, and this listing of gateway pods shows none as `Terminating`:

```bash
kubectl -n mcp-tunnel get pods -l app.kubernetes.io/component=gateway
```

Only then restart:

```bash
kubectl -n mcp-tunnel rollout restart deployment/mcp-tunnel
```

The same order applies to a corrected tunnel ID. Use your install's name where it differs from `mcp-tunnel`. For research preview tunnels, the procedure covers release 3.0.0 and later.